Diego is writing the code that crops and enlarges part of a browser screenshot for an agent that checks invoice pages. He has four numbers in front of him and needs to know their order and what they are measured against.

For the browser toolset's `zoom` tool in the Claude beta Messages API, the `region` field of `BetaBrowserZoomInput` is an array of exactly four numbers: both `minItems` and `maxItems` are 4. The order is [x0, y0, x1, y1], and the unit is viewport pixels. These coordinates share the viewport-pixel space of a full screenshot, so a position read from a full screenshot is used as it stands.

```json
{ "region": [400, 520, 760, 600] }
```

In this example x0 is 400, y0 is 520, x1 is 760 and y1 is 600. An array with three or five numbers does not fit the schema.